**Q: I'm setting up a self-hosted sandbox on Claude Models on Google Cloud (Anthropic managed). I just run `ant beta:worker`, right?**

That command isn't supported on this platform, and neither are the worker helpers in the SDKs. Self-hosted sandboxes themselves are available on Claude Models on Google Cloud (Anthropic managed), in beta, but the worker is something you build: write your own against the Environments Work endpoints.

Budget engineering time for this if your plan assumed the ready-made tooling. A setup built around `ant beta:worker` or an SDK worker helper needs that piece replaced with custom code that calls the Environments Work endpoints. The worker you write authenticates with Google Cloud credentials.